Ayumi wants the MCP Inspector's web interface to load over an encrypted connection without adding a proxy in front of it. She pointed it at her certificate file, and the Inspector refused to start.

Serving the web UI over `https` takes two environment variables set together. `INSPECTOR_TLS_KEY_PATH` names the PEM private key, and `INSPECTOR_TLS_CERT_PATH` names the PEM certificate or chain for that key. Ayumi had set only the second one.

```bash
INSPECTOR_TLS_KEY_PATH=./key.pem \
INSPECTOR_TLS_CERT_PATH=./cert.pem \
mcp-inspector --web
```

Three mistakes cause a startup error: setting one variable without the other, naming an unreadable file, or supplying a key and certificate that are not a usable pair. The listener does not fall back to `http` in any of them. A blank value counts as unset. Only the UI listener is covered; the sandbox and app-origin listeners stay `http`.